**Is there a `to` parameter so I can prove consistency between two past Access Transparency checkpoints, say Monday's and Wednesday's?**

There is none. On Anthropic's Compliance API, `GET /v1/compliance/transparency_log/consistency` takes `from` (the tree size of the checkpoint you hold) and an optional `organization_id`, and the proof always runs to the latest published checkpoint. A checkpoint is the signed statement that commits to every log entry so far.

The API also never serves historical checkpoints. If you discarded Monday's checkpoint, you cannot download it again. Keep the checkpoints you are served, because each later consistency check starts from one you saved. The transparency log is a beta part of Access Transparency, and its endpoints can change during the beta.